# Worked example: a pushed authorization request from a desktop app

A desktop app uses signing in with Claude, a beta service whose endpoints can change. The team chooses a pushed authorization request (PAR), where the authorization parameters go in a request body and not in the authorization URL's query string.

**Registration.** The app's listening port varies, so the team registers `http://localhost:*/callback`. The asterisk accepts any port. Desktop and CLI apps of both client types can take the callback on `localhost`, `127.0.0.1`, or `[::1]`.

**Push.** On this run the app listens on port 49800. It sends its parameters to the PAR endpoint, `https://auth.claude.com/v1/oauth/par`. The body includes these values, among the other authorization request parameters:

```
scope        = openid profile
redirect_uri = http://localhost:49800/callback
```

**Authorize.** The PAR endpoint returns a `request_uri`. The app puts that value in the authorization URL, built on `https://auth.claude.com/oauth/authorize`. This is the only situation in which `request_uri` is sent. The discovery document's `request_uri_parameter_supported: false` doesn't block this step: it says only that `auth.claude.com` won't retrieve an authorization request from a developer-hosted URL.

**Request tokens.** The token request goes to `https://auth.claude.com/v1/oauth/token`. For authenticating clients there, the discovery document lists three methods: `private_key_jwt`, `client_secret_post`, and `none`. It also lists the signing algorithms for that authentication: `ES256`, `ES384`, `ES512`, `ML-DSA-44`, `ML-DSA-65`, `ML-DSA-87`, `PS256`, `PS384`, `PS512`, `RS256`, `RS384`, and `RS512`.

Because the scope included `openid` and `profile`, the response has an ID token that identifies the person and contains their name.